Claude Managed Agents is the Anthropic product that Rakuten used to ship enterprise agents across product, sales, marketing and finance. According to Anthropic's case study on Rakuten, this happened when Anthropic released the product, and each specialist agent was deployed within a week. The agents plug into Slack and Teams, letting employees assign tasks and get back deliverables such as spreadsheets, slides and apps.